**Code review: the answer step of a basic RAG pipeline with the Anthropic Python SDK**

A teammate submitted the generation half of a retrieval augmented generation (RAG) pipeline, modeled on the Claude Cookbook RAG guide of July 2, 2024. Here `prompt` holds the question and the retrieved passages.

```python
client = anthropic.Anthropic(api_key=os.getenv("ANTHROPIC_API_KEY"))

response = client.messages.create(
    model="claude-haiku-5-5",
    max_tokens=2500,
    messages=[{"role": "user", "content": prompt}],
)
answer = response.content[0].text
```

**Must fix: the last line.** Current Claude models may return a thinking block first, so position 0 of `response.content` is not guaranteed to be the answer. The guide's `answer_query_base` function makes this same `claude-haiku-5-5` call with `max_tokens=2500`, but it returns the text blocks joined together:

```python
def get_text(response):
    return "".join(block.text for block in response.content if block.type == "text")

answer = get_text(response)
```

**Optional: the client line.** Handing `ANTHROPIC_API_KEY` to `api_key` repeats the default. `anthropic.Anthropic()` reads that environment variable without being told, so either form is correct.

**Please confirm: the prompt.** It is built elsewhere, so check it against the guide's version, which does four things. The question sits inside `<query>` tags. The retrieved context sits inside `<documents>` tags. Claude is told to stay faithful to the context and depart from it only when 100% sure that it already knows the answer. Finally, Claude is asked to answer at once, without preamble such as "Here is the answer". The whole prompt travels as one user message, as the submitted call already does.